A university course assistant shows references under its answers, and students complain. Some links expire after a day, others are bare file names, and half the entries are labeled "Untitled".

Those labels come from the app itself. In the Claude API, a citation to a `search_result` block carries the `source` and `title` that the developer supplied on the block, so cleaning up the input improves the references. Use clear, permanent URLs for `source`, and stick to one source format across the whole application. Give each result a descriptive `title` that accurately reflects what it contains, and keep formatting consistent from one result to the next.

```json
{
  "type": "search_result",
  "source": "https://example.com/courses/bio101/cell-division",
  "title": "Biology 101: Cell Division",
  "content": [{ "type": "text", "text": "Mitosis produces two daughter cells." }],
  "citations": { "enabled": true }
}
```